A plugin in Claude Cowork packages the skills, connectors, and slash commands for a role. The guided setup started with `/setup-claude` installs a plugin matched to the role the user picks and connects the tools that plugin uses. Because of this packaging, finishing setup leaves the user with a starting point for real work instead of an empty session.